**Keeping a model choice when the project pins another**

Daniel contributes to an open-source library whose project settings fix a particular model for Claude Code. He preferred another one, yet every restart put him back on the project's choice, and he kept a sticky note reminding himself to switch.

The `/model` command, which selects the active model, was improved for this case in Claude Code 2.1.117 (April 22, 2026). Selections began persisting across restarts even when the project pins a different model. Daniel picks once:

```text
/model
```

The same release made the startup header show when the active model comes from a pin, either from the project or from managed settings, the configuration an administrator controls. A glance at the header on launch tells Daniel whether a pin supplied the model he is about to use.